To let agents use a system from the web, from mobile and from cloud-hosted environments alike, only one Model Context Protocol (MCP) server configuration covers all three, according to Anthropic. Major MCP clients, the agent-side applications that connect to servers, are all optimized for that same configuration. Anthropic's April 2026 advice is therefore to build the MCP server as a remote server, which it treats as the thing that gives an integration its distribution.